**Why do long-output samples stop at 20000 tokens?**

*Curious about something: Python samples for long Claude replies set `max_tokens=20000`. Why that number? I'd rather put 30000 on a plain `create` call.*

The number comes from the Anthropic Python SDK, which requires streaming when `max_tokens`, the cap on generated tokens, is above about 21k. A value of 30000 is past that point, so such a request has to stream, for example with `client.messages.stream(...)`. To stay non-streaming, choose a lower value such as 20000:

```python
response = client.beta.messages.create(
    model="claude-opus-5-6",
    messages=[{"role": "user", "content": prompt}],
    max_tokens=20000,
)
```

If you do stream, the stop reason arrives in the `message_delta` event, where you read it from `event.delta.stop_reason`.